Before turning on a feature for her market research agent, Mei-Ling wants to know who decides the steps of a long job and which agents carry them out. She suspects that she will have to script the sequence herself.

In Claude Managed Agents she does not write it. According to the beta Agents API reference, each workflow run follows a plan, and the plan is a program that the agent writes. A plan can draw on two kinds of agent. Predefined agents are the saved agents named in the `predefined_agents` list of the workflows configuration. Inline agents are ones that the plan defines itself, and they are not saved.

Mei-Ling's part is the configuration: she sets the workflows `type` to `"enabled"` and lists any saved agents, such as her survey-coding agent, in `predefined_agents` so that a plan can use them.